Running an outbound calling campaign from Claude means creating the campaign, adding contacts, acting on it and reading its stats. The matching tool names are `create_campaign`, `add_campaign_contacts`, `campaign_action` and `get_campaign_stats`, and they come with the ThunderPhone connector for AI phone agents. Starting a campaign needs a second confirmation step, and the people called must have consented.